Four requests land on a school bursar's desk in one morning: add a formatted totals row, load thousands of fee records, glance at a colleague's sheet, and understand how the budget model calculates. Anthropic's xlsx skill, a set of spreadsheet instructions for Claude in the anthropics/skills repository, assigns a different tool to each. To create or edit with formulas and formatting, it names `openpyxl`. For bulk data in or out, it names `pandas`, through `read_excel` and `to_excel`. A quick look at a sheet is done with this command:

```bash
markitdown file.xlsx
```

Reading a model, meaning both its formulas and its values, takes two `load_workbook` passes. The skill explains why: the default load yields formula strings with no values, while `data_only=True` yields cached values with the formulas gone, so one pass cannot give both.